A developer whose streamed answer broke off after a timeout should check the model version before building the follow-up Messages API request, known as the continuation request. If the model is Claude 4.6 or newer, the text received so far belongs in a `user` message, together with an instruction to pick up where the response stopped. If it is Claude 4.5 or older, that same text opens a new `assistant` message. Saving the content beforehand and streaming the rest afterward work alike across generations. Streams using structured outputs or strict tools are never continued from partial output.